**Beta or not? Mid-stream safety stops for direct API and AWS users**

*I keep a list of which beta features our stack touches. We call the Claude API directly and also use Claude Platform on AWS. Where do streaming refusals land?*

That depends on the API rather than on which of those two platforms you use, since both have the same status. A streaming refusal is a response that a safety classifier stops while it streams.

| API | Status on the Claude API and Claude Platform on AWS | Models |
| --- | --- | --- |
| Messages API | Available | All models |
| Managed Agents | Beta | All models |

So only the Managed Agents usage goes on your beta list. The choice of model doesn't change either row, and streaming refusals are always on in both APIs.